Something went wrong on step twelve of a run in which Claude Sonnet 5 renamed clips inside a desktop video editor. The developer wants to see what the screen looked like at that moment and expects to download the images from Anthropic.

The place to look is her own environment. The computer use tool is a client-side tool: screenshots, mouse actions, keyboard inputs and files from a session are captured and stored in the developer's environment, not by Anthropic. To review a run later, she has her application save those screenshots itself.

Anthropic does process the screenshot images and action requests in real time as part of each API call, and its API and data retention terms govern retention for those requests. Because her application controls where and how the data is stored, the computer use tool is eligible for zero data retention (ZDR), with restrictions applying to Covered Models.